A language tutor has a spare workstation under her desk and wants an AI agent to run there, on her own machine, while still remembering each student's weak spots from one lesson to the next. The docker-memory demo in Anthropic's claude-quickstarts repository, at `managed-agents/self-hosted-sandboxes/docker-memory`, is built for that shape of problem. It runs managed-agent sessions on your own hardware with a memory store, a set of memories that persists across sessions.

The host side is simple. A self-hosted environment acts as a work queue, and the host polls it with the `ant` CLI. Each time it claims a session, it starts one Docker container for that session. Her workstation does the running, and the memory store carries what the agent learned forward into later sessions.